When the question is whether unbuffered streaming of tool parameters from Claude falls within HIPAA readiness, the answer is yes: the status is Eligible. The behavior in question is what a streaming Messages API request gets by setting `eager_input_streaming` to `true` on a user-defined tool. Claude Platform calls this HIPAA-eligible feature fine-grained tool streaming.